The Verification Portal (portal.anthropic.com) can put two questions to a company before it accepts the terms for Enterprise Frontier Safeguards, a Claude Platform beta: how its organization and each linked organization are used, and whether each processes protected health information (PHI). **Internal use** means only your team uses Claude, for example for coding help. **Customer use** means people outside your business use your product or service, including when it's free or end users cannot prompt the model. The use answer can take effect immediately.